Restrictions and bans that predate your webhook endpoint's registration, or predate Anthropic turning on event delivery for your organization, have to be found by querying. They remain visible on each Claude API user profile, so list profiles using `enforcement_status[]=restricted` together with `enforcement_status[]=banned`. The organization webhooks beta won't announce them with a `user_profile.enforcement_action_opened` event. Note too that delivery of user profile events isn't live, so Anthropic doesn't send that event type.